**Q: One agent in my Claude Code workflow has gone off track, but the rest are doing useful work. I think Claude can halt just that one without ending everything. Is that correct?**

Yes, from Claude Code 2.1.333 onward. That release gave Claude the ability to stop a single running agent of a workflow while the other agents continue. The changelog lists it as "the ability for Claude to stop one running agent of a workflow while the others continue," so the stop is something Claude itself performs. The agent that has gone off track can be ended on its own, and the remaining agents in the workflow keep running.